**Q: Surely Claude Tag settings never leak between workspaces on an Enterprise Grid?**

One does. Suppose a Slack channel is also set up under another workspace of its Grid, and `enabled` is stored as `true` for it there. If neither the channel nor its own workspace sets `enabled`, that `true` takes precedence over your organization's Slack defaults. It's the only setting inherited this way, so the model, instructions and the rest don't cross over.

A read with `include_inherited=true` in the Claude Tag API (beta, available to Claude Enterprise organizations only) returns that `true`. Treat it with care: in channels shared across workspaces, Claude might follow your Slack defaults alone, and no response shows when that happens.